Whenever his company forms a new department, platform engineer Kofi wants his Go provisioning script to set up a matching group of people in the Anthropic organization. The script should look at the existing groups first so that it does not make a duplicate.

The Anthropic Go SDK handles this through RBAC (role-based access control) groups. `client.Organization.RBACGroups.List` takes `anthropic.OrganizationRBACGroupListParams`, sends GET `/v1/organizations/rbac_groups` and returns a `*pagination.PageCursor[anthropic.RBACGroup]` page. `client.Organization.RBACGroups.New` takes `anthropic.OrganizationRBACGroupNewParams`, sends POST to that same path and returns the created `*anthropic.RBACGroup`. The creating method is named `New`, not `Create`.

```go
// query is an anthropic.OrganizationRBACGroupListParams
groups, err := client.Organization.RBACGroups.List(ctx, query)

// body is an anthropic.OrganizationRBACGroupNewParams
group, err := client.Organization.RBACGroups.New(ctx, body)
```